**Q: My understanding is that the AI Agents for GoHighLevel plugin can make an agent do things, like book appointments, and not only chat. Is that correct?**

Correct. The `set-agent-actions` skill in this MakeBox plugin for Claude gives a GoHighLevel AI agent an action. Booking appointments is one example. Others are handing over to a person, transferring a call, starting a workflow, sending a text and automatic follow-ups. The skill is not limited to adding new actions: it can also change an action that the agent already has. If your agent already transfers calls and you want that action changed, `set-agent-actions` is the skill for it.